No code reaching production without a baseline security review is the outcome that Anthropic describes for teams that review every new pull request automatically. In Anthropic's account, published on August 6, 2025, the whole team then shares one consistent security review process. The tool it credits with this is the security review GitHub action for Claude Code.